# Decision guide: what Claude does for each kind of trigger

Stage 6 (Maintain) of the AI-native SDLC playbook lets work reach Claude from metrics and from people. A 3σ breach means a reading more than three standard deviations above the metric's rolling mean, and a drift rule flags slower movement. Match the trigger to the response.

| Trigger | What Claude does |
|---|---|
| CI test failure rate breaches 3σ | Quarantines the flaky test or opens a revert PR, and the review gate decides |
| Post-deploy 5xx rate breaches 3σ with a deployment in the window | Triggers the existing rollback pipeline |
| PR cycle time trips a drift rule | Writes a report for engineering leadership |
| Urgent message in a Slack incident channel | Acts as first responder through Claude Tag |
| Small, well-bounded ticket or channel request | Delivers a PR through the review gate |
| Larger ticket or channel request | Writes `intent.md` for Stage 1 (Plan) |

The first three rows belong to the control-band monitoring agent. The third shows that the same harness serves process metrics as well as production ones.

The last three rows need Claude Tag, a public beta currently available in Slack. It adds Claude to a channel as a member with its own identity, so a 10 p.m. request for a fix is picked up at once, and the response feeds the loop and its memory for later incidents. Non-incident work reaches it when Claude is tagged on a ticket over MCP or asked in the channel.

For the monitoring loop, human control holds in every case. A service owner triages and approves findings, changes use the normal PR review gate, and the agent can trigger only runbooks that were approved beforehand.